The Messages API's account check on thinking blocks (Claude's encrypted reasoning) doesn't fail a request. On Claude Mythos 5.2, Claude Fable 5.2, Claude Sonnet 5.5, and Claude Haiku 5.5, when a request includes thinking from an account that isn't linked to the requesting account, the API drops that thinking and the request continues. No error is returned. The next response may be slower and use more tokens, similar to what follows a compaction, where older turns are summarized.